**Where an MCP elicitation question and its answer travel**

A server that needs user input while handling a client request has to deliver its question and later receive the answer. Under version 2026-07-28 of the Model Context Protocol (MCP) specification, the answer arrives with a retry: the client repeats the original request and puts its result in `inputResponses`. The question, an `elicitation/create` request, reaches the client earlier inside the `inputRequests` field of an `InputRequiredResult`. Neither location depends on the elicitation mode, so form mode and URL mode requests are both delivered and answered this way.